`runner.generateToolResponse()` gives access to a turn's tool results in the Claude API's TypeScript SDK tool runner (beta). Await it when `message.stop_reason === "tool_use"`, confirm that the returned message's `content` is not a string, and mutate the `tool_result` blocks in place. The runner then appends the assistant message and its cached, now mutated, tool response automatically, so calling `pushMessages` is unnecessary. This example adds `cache_control` for prompt caching.

```typescript
for await (const message of runner) {
  const toolResultMessage =
    message.stop_reason === "tool_use" ? await runner.generateToolResponse() : null;

  if (toolResultMessage && typeof toolResultMessage.content !== "string") {
    for (const block of toolResultMessage.content) {
      if (block.type === "tool_result") {
        block.cache_control = { type: "ephemeral" };
      }
    }
  }

  console.log(message.content);
}
```